`approval_required` is an error that the Admin API's External Storage attach request can return. That request attaches a customer-owned bucket to a workspace for Enterprise Frontier Safeguards (EFS), which is in beta. The error relates to getting Anthropic's approval to turn off Anthropic Human Review. It is separate from `grant_required`, which the same request returns when Anthropic's approval of customer-owned storage doesn't cover the workspace.